Claim-Evidence-Reasoning Explanation is the written, evidence-based explanation phase of a grades 6–8 science lesson in Anthropic's `k12-lesson-plan-creation` skill, and it differs by grade. In grades 6–7 students write in Claim-Evidence-Reasoning format. Grade 8 introduces competing explanations, and students must address and rebut an alternative explanation.